An electronics retailer's chat starts with sales questions and sometimes turns to repairs. Yusuf, the developer, calls Claude on Amazon Bedrock from Python and wants the assistant to switch from sales advisor to repair technician when the topic shifts. His first idea is to mark a point in the conversation history where new instructions take over.

On Amazon Bedrock, role instructions form the system prompt, sent in the top-level `system` parameter of the `converse` call. That value can be changed between requests, but not partway through a single `messages` list. Yusuf therefore picks one prompt for each call:

```python
response = client.converse(
    modelId=model_id, messages=messages, system=[{"text": sales_prompt}]
)

# a later request
response = client.converse(
    modelId=model_id, messages=messages, system=[{"text": repair_prompt}]
)
```

Here `sales_prompt` and `repair_prompt` are two non-empty strings describing the roles.